**Are thinking progress updates eligible for zero data retention?**

Yes, with one qualification. Zero data retention (ZDR) eligibility extends to the Claude API feature that returns progress updates inside `thinking` blocks, but Covered Models are subject to restrictions. The feature is still in beta, so a request has to opt in. It does so by setting `"display": "updates"` in the `thinking` parameter and by sending the beta header that switches the feature on, which is named `thinking-display-updates-2026-08-18`.